**The commonest silent error in a projection row**

A single edited cell in the middle of a row is the commonest silent error in a financial model, according to Anthropic's xlsx skill, which is why it has Claude keep formulas consistent over all projection periods. Two companion rules go with this one. Any denominator that could be zero gets a guard, and no assumption is buried in a formula: `=B5*1.05` is replaced by `=B5*(1+$B$6)`, with the assumption in a labeled cell. These structure rules apply unless the user or the existing file dictates otherwise.